**Move or assign: what `attendeeStatus` 3 means in the Zoom Web SDK**

A value of 3 (IN_BO) for `attendeeStatus` tells a Zoom Web SDK app that the user already sits in a breakout room. For such a user the right operation is a move rather than an assignment, so the status should be read before the app assigns anyone.

```javascript
const { attendeeStatus } = response.result;
if (attendeeStatus === 3) {  // IN_BO
  // User already in a room - move instead of assign
}
```

Here `response` is what the `success` callback of `ZoomMtg.BreakoutRoom.getUserStatus` receives when called with the user's `userId`. The recommendation to call it first comes from the breakout-rooms reference in the Zoom plugin for Claude.